Ctrl + C has two effects in Claude Code, and the state of the prompt decides which one you get. It cancels the current input, unless the prompt is empty, in which case it exits Claude Code. Check whether the prompt holds any text before pressing it if you want to stay in the session. The command `/exit` (alias `/quit`) also quits the CLI. Shortcuts vary slightly by terminal and IDE, and `?` lists the exact ones for yours.